**Why a hook's rewritten tool input lost keys or denied the call**

If a Claude Code hook supplies tool input and some keys vanish, or the tool call ends up denied, the cause may be validation. Unknown keys are dropped, while input the tool rejects denies the call outright. This is the same checking that applies to the input Claude itself produces. Claude Code 2.1.300 (October 14, 2026) extended it to the `updatedInput` value from two hook types, PreToolUse and PermissionRequest.